**Plugin suggestions in Claude Code cloud sessions**

A plugin suggestion is a card that appears in the conversation of a Claude Code cloud session. It lists one or more plugins with an **Add** button, and it means that Claude is proposing those plugins for the task at hand. Claude can make such a suggestion without being asked. The user doesn't have to respond, because Claude carries on with the task either way.